Each new chat about his job hunt starts the same way for Viktor, a warehouse supervisor moving toward operations roles. He attaches his resume, attaches his planning document, attaches his spreadsheet of accomplishments, and types out his situation again.

A Claude Project ends the repetition. Viktor creates a Project for his career work and uploads the resume, the action tracker and the skills log once to its Project Knowledge, the place where a Project's files are kept. From then on, every conversation in that Project automatically has access to all of it. He doesn't re-upload the files or re-explain the context.

The access belongs to conversations inside the Project, so he starts his career chats there. A question about interview preparation on Tuesday and one about a cover letter on Friday both draw on the same three files.